An engineering manager has no login for the team's AWS console. She filed a feature request for the autonomous agent to build and wants to follow its progress from the code host she already uses.

The observability summary in LEARNINGS.md, part of Anthropic's archived riv2025-long-horizon-coding-agent-demo repository, lists two signals that appear on GitHub, and marks both as working.

The first is comments on the GitHub issue. The script `bedrock_entrypoint.py` posts them when an agent session starts and when it completes, so the issue thread shows both ends of a session.

The second is commits on the `agent-runtime` branch. Two mechanisms push them: a post-commit hook and a periodic push loop. The manager can read the issue thread to learn whether the session has begun or finished, then open the `agent-runtime` branch to see what has been committed.